**What a multi-hop question needs from extraction and entity resolution**

A multi-hop question, one that chains facts from separate documents, relies on two earlier stages of the pipeline in the Claude Cookbook guide "Knowledge graph construction with Claude". Extraction must have found the relevant edges wherever they occur, such as person→mission edges in one document and person→location edges in another. Entity resolution, which merges different names for the same entity into one canonical node, must then have unified the person nodes so that those edges actually meet.